**Why a concrete word rule outranks a value statement**

A document that says only "We believe in innovation" offers abstract values, so it scores 0.2, while one that says "Use 'platform' not 'tool'" gives a specific rule with an example and scores 1.0. Between them sit general principles ("Be authentic") at 0.4 and detailed guidelines ("Tone should be warm but professional") at 0.7. The principle behind this scale is that detailed, actionable guidance outranks vague principles. In the discover-brand skill of Tribe AI's Brand Voice plugin for Claude Cowork, the scale is called Specificity, the fourth ranking factor, worth 15% of the composite score.